A colleague told me the demo in Anthropic's webinar "Claude for Financial Services: Putting agents to work" is only about deals, so there's nothing in it for those of us in operations. Is she right?

She is mistaken about the scope. The on-demand webinar includes a working demo of Claude agents on representative financial services workflows, and Anthropic's description names both kinds: deal-side and operations. According to that description, the workflows are run end to end, on the documents and data that those workflows actually use. Someone in operations can therefore expect the demo to cover that side of the business along with the deal work.